**Barcode Generator for Claude: two parts, and one of them calls an outside API. Correct?**

Correct. The Claude marketplace listing for the Barcode Generator plugin shows two items under "What's included". The first is Pagespool for Zint, which connects to `api.pagespool.com`. The second is named `barcode-generator`, and its description says to use it when someone needs a barcode, a QR code or a sheet of barcode labels to print. Of the two, Pagespool for Zint is the one for which the listing names a host that it connects to.